**`--continue`, `--resume` and `/resume` across providers**

`--continue`, `--resume` and `/resume` pick up an existing Claude Code session. In version 2.1.359, released January 5, 2027, all three were changed to ask before continuing a session that came from another provider. The behavior differs when `-p` is used: there, Claude Code stops rather than asking.